A decision record in the Model Context Protocol (MCP) project is the write-up of a technical or governance decision. It names five things: who decided, the context, the options considered, the rationale, and the next steps. Two kinds of change get an additional entry. Specification changes are also recorded in the changelog, and process changes are also recorded in the MCP community pages.